**`left_click` lines, error text and other unfiltered driver output**

`left_click` may return a line of text, and Claude gets that line with any local path still in it. Three other texts get the same treatment in the browser toolset (beta, Anthropic Python and TypeScript SDKs): the error text of a member (a browser action in your driver), a failed download's error, and the message of a dismissed dialog. The checks you configure need care too. A `ToolError` from your URL policy, file policy or `confirm` callable arrives exactly as worded, so write it without local paths.